**More style rules can only help, surely? I plan to stack Anthropic's report-writing block on top of our existing style guide for Claude Fable 5.2.**

Prune the style guide first. Claude Fable 5.2 follows writing style rules closely, so a strict rule has a visible cost. A hard limit such as "one instruction per sentence, in 20 words or fewer" can make its prose choppy. Go through your system prompt, remove the style rules you no longer need, and only then add the block headed `# Communicating clearly`, which is Anthropic's text for making final reports and handoffs readable to someone who hasn't seen the tool calls. Apply both edits in new conversations, since changing `system` in a stored conversation can fail the prefix check.